**Q: I'm setting up a self-hosted sandbox for Claude Managed Agents on Claude Platform on AWS. Do I generate an environment key for the worker? And is it the same story on Google Cloud?**

No environment key is involved on either one. The worker, which is the program you run to carry out the agent's bash and file tool calls on your machines, authenticates with the platform's credentials on both Claude Platform on AWS and Claude Models on Google Cloud (Anthropic managed).

The environment key is what a self-hosted worker uses in the general Claude Managed Agents (beta) setup, where you generate it in the Claude Console and then store and rotate it. On these two cloud platforms, the platform's credentials take its place, so instructions about generating a key don't apply to your worker.